An HVAC company's field assistant starts every chat with a long system prompt full of equipment specifications, and its developer had placed prompt cache breakpoints (the `cache_control` markers that say what to cache) with care. After moving to a setup where the Claude API holds each conversation between turns, she prepares a commit deleting those markers, assuming that server-side storage makes them redundant.

The commit should be dropped. She is using message threads, a beta Messages API feature with the header `message-threads-2026-08-12`, and a thread caches nothing on its own. Choosing breakpoints remains her job, as it was without a thread, although some caching limits differ inside one.

Placement follows the thread's field rules. `system` and `tools`, with any `cache_control` on them, go on the create request only. A top-level `cache_control` must have the same value on every request of the thread, or the API returns a 400 `thread_fingerprint_mismatch`.